The SKU of your Azure Key Vault decides which key types are available for Claude's customer-managed encryption keys (CMEK). A Standard vault supports just one: software-protected RSA of at least 3072 bits, `--kty RSA`. A Premium vault accepts that type and adds hardware protection, either as RSA of at least 3072 bits (`--kty RSA-HSM`) or as 256-bit AES. Anthropic's strong recommendation for any new key is the AES option, `--kty oct-HSM`.